**Three tool-choice values for structured outputs in MCP sampling**

Structured outputs are a common use case that tool calling in Model Context Protocol (MCP) sampling was designed to allow. To that end, the proposal SEP-1577 (created 2025-09-30) let a server pick one of three strings in its `sampling/createMessage` request: `"none"`, `"required"` or `"auto"`. The chosen value goes in `toolChoice.mode`. Since SEP-1577 is a record of the accepted design, changes made after finalization are found in the current MCP specification and its changelog.